The question-asking tool in Claude Code blocks the agent loop until the question has been answered. Blocking is possible because asking a question is a dedicated tool, one defined for that single action. For agents built on the Claude API, this illustrates that a dedicated tool lets the harness, the developer's code that handles Claude's tool calls, pause the agent while it waits for user input.